**Q: Does it matter how much I put in the header block at the top of SKILL.md? I assumed more metadata could only help Claude.**

It matters, and more is not better here. That header block is the frontmatter of a custom skill's SKILL.md file, and the Claude Cookbook lists minimal frontmatter as a performance strategy: keeping it small makes skill discovery faster.

The Cookbook gives two sizes to work within. The `name` field gets 64 characters, and the `description` field gets 1024 characters. Longer material has other homes in the recommended layout: the SKILL.md file as a whole is kept under 5,000 tokens, and a separate `REFERENCE.md` holds additional documentation.